An invoicing bot for freelancers can email invoices to clients through a tool. Its Python code loops over the Anthropic SDK's beta tool runner, created by `client.beta.messages.tool_runner(...)` with `stream=True`. A reviewer spots that it calls `runner.generate_tool_call_response()` after every single turn, treating the call as a harmless way to fetch results.

The method does real work: it executes the tools. It must never be called for a turn whose `stop_reason` is something other than `tool_use` or `pause_turn`, the two reasons that mean the turn continues. For a turn that ended with `max_tokens`, for example, the loop stops right there.

```python
message = stream.get_final_message()
history.append({"role": "assistant", "content": message.content})
if message.stop_reason not in ("tool_use", "pause_turn"):
    break  # no tool execution for this turn
```

Past that check, the call is allowed, and its result is appended to the history when it is not `None`.